The head of investor relations at a listed company learns that a planned acquisition will be paid for with the company's own shares. Existing holders will ask her how many shares the sellers get and what that does to their stake in earnings.

For stock deals, the merger-model skill in the investment-banking plugin of Anthropic's anthropics/financial-services repository gives Claude two instructions. The first is to use the acquirer's current share price for the exchange ratio, which is the number of acquirer shares given for each target share. The second is to note the dilution from new shares, since the combined earnings are divided among a larger share count. The current share price is one of the acquirer inputs gathered in Step 1. New equity issued appears in the sources and uses table, and pro forma shares appear in the earnings-per-share table.